Kiln time at a pottery studio is reserved through a Python assistant that calls Claude twice: once with the member's request and once with the calendar's confirmation. While tidying the code, the developer asks which settings have to differ between the calls.

Ring 1 of Anthropic's "Build a tool-using agent" tutorial, a program with one tool and one tool call, changes only `messages`. Both `client.messages.create` calls share the model, the token limit, the tool definitions and the `tool_choice` value, so one helper can serve both:

```python
import anthropic

client = anthropic.Anthropic()

def ask(tools, messages):
    return client.messages.create(
        model="claude-opus-5-6",
        max_tokens=1024,
        tools=tools,
        tool_choice={"type": "auto", "disable_parallel_tool_use": True},
        messages=messages,
    )
```

The first call sends the user message alone. The second sends that message, Claude's earlier response as an assistant message, and a user message containing the `tool_result` block with the confirmation.